A hobbyist who tries plugins from many marketplaces asks whether text written by a stranger could hide odd characters in what his terminal displays. Claude Code 2.1.247 hardened plugin marketplaces on this point. Names containing control or invisible characters are rejected, and marketplace-supplied text in `/plugin` and `claude plugin` output is escape-safe.

He also notices that some links in Claude Code's rendered markdown appear as ordinary text. That comes from a second change in 2.1.247. A terminal hyperlink renders as plain text when its target meets any of three conditions: it points at a network or automounter path, it contains a control character, or it leads with an invisible character. A plain-text link in his output may therefore have one of those targets.